**Q: The buttons in my Zoom chatbot message can't be clicked. Each one has its label set, so what's missing?**

A `value` field is missing. The Zoom plugin's Team Chat troubleshooting guide, in Anthropic's knowledge-work-plugins repository, gives a missing `value` as the cause of buttons that are not clickable. Each item in a block of `"type": "actions"` needs both `text` and `value`, so an item like `{ "text": "Click Me" }` on its own is incorrect. The guide's corrected block is:

```javascript
{
  "type": "actions",
  "items": [
    { "text": "Click Me", "value": "clicked" }
  ]
}
```